`employee-pay-statement-skill`, also called Employee Pay Statement, is one of four skills in the UKG Anywhere plugin for Claude. It shows the pay statements in UKG that belong to the signed-in employee. The skill can display the latest statement or the last N statements, pay for a month, quarter, year or date range, and totals. It also explains earnings, deductions, taxes and taxable wages.